`phone:read:sms_session` is a granular OAuth scope shared by three Zoom Phone SMS endpoints: "List user's SMS sessions in descending order", "Sync SMS by session ID" and "Get SMS session details". The Zoom plugin's `granular-scopes.md` reference, kept in anthropics/knowledge-work-plugins, lists the same three forms of the scope for every one of these endpoints:

```
phone:read:sms_session
phone:read:sms_session:admin
phone:read:sms_session:master
```